# Code Review: Porting an Image Request to a PDF (Claude API, Python)

**Submitted change:** A teammate copied working image code to send a PDF to Claude through the Claude API and updated only the file name.

```python
with open("earth.pdf", "rb") as f:
    image_bytes = base64.standard_b64encode(f.read()).decode("utf-8")

block = {
    "type": "image",
    "source": {
        "type": "base64",
        "media_type": "image/png",
        "data": image_bytes,
    },
}
```

**Overall:** Starting from image code is a sound approach, because PDF requests and image requests use almost the same code. The port involves four edits, and this submission makes only the first, switching the file extension from `.png` to `.pdf`.

**Comment 1, required: block type.** The `block` dictionary is a content block, one typed item in a message to Claude. Its `"type"` still reads `"image"`, which is the value for pictures. A PDF goes in a block whose `"type"` is `"document"`.

**Comment 2, required: media type.** Inside `"source"`, the `"media_type"` field labels the file format and still says `"image/png"`. The correct value for a PDF is `"application/pdf"`. Together with the block type, this is one of the two file type specifications that separate a PDF request from an image request.

**Comment 3, readability: variable name.** The name `image_bytes` no longer describes what the variable holds. Renaming it to `file_bytes` is for clarity only and leaves the request itself unchanged.

**Revised version:**

```python
with open("earth.pdf", "rb") as f:
    file_bytes = base64.standard_b64encode(f.read()).decode("utf-8")

block = {
    "type": "document",
    "source": {
        "type": "base64",
        "media_type": "application/pdf",
        "data": file_bytes,
    },
}
```